A covering analyst has worked out a discounted cash flow (DCF) value for a stock and lined up a few peers, but he has not yet settled on a rating. He asks whether the final report can start anyway. According to the Task 5 (Report Assembly) checklist of the initiating-coverage skill in Anthropic's financial-services repository, it cannot. The checklist verifies that the Task 3 valuation analysis is complete, that a price target has been determined, and that a recommendation is set as BUY, HOLD or SELL. It also verifies a DCF analysis complete with a sensitivity table and a comparable companies analysis complete with a statistical summary. Because the recommendation is missing, the skill's rule applies: stop and complete the missing task first.